**Design note: rulesets as stored, versioned artifacts**

The Claude Cookbook guide "Content policy enforcement with Claude" (August 13, 2026) treats the compiled ruleset, a JSON document of deterministic rules produced by Claude from policy prose, as an object with its own life. Three choices in its Python notebook follow that view.

**Inputs are data.** What a ruleset enforces is determined by a domain's `policies.md`, `schema.json` and `context.json`. The rest of the pipeline holds nothing specific to advertising, which lets identical code serve another kind of content once those three files are written for it.

**Compiled output is cached.** A ruleset is written to `evaluation/compiled/<name>.json` the first time a domain is compiled, and later runs read that file and skip recompiling.

```python
CACHE = pathlib.Path("evaluation/compiled")
CACHE.mkdir(parents=True, exist_ok=True)

def rules_for(name, dom):
    if name == "ad_creatives":
        return golden
    cache = CACHE / f"{name}.json"
    if cache.exists():
        return json.loads(cache.read_text())
    doc, attempts_ = compile_policies(dom["policies"], dom["schema"], dom["context"])
    cache.write_text(json.dumps(doc, indent=2))
    return doc
```

The `ad_creatives` domain is the exception. It returns `golden`, the hand-written compilation of the ad policy that keeps results reproducible from run to run, and never touches the cache. The only test before reuse in this function is whether the file exists, so an edited `policies.md` is not recompiled while the old file is present.

**Changes create versions.** When a policy team sends one new sentence, its compiled rules are appended to produce a new version of the ruleset. The existing version is never edited in place. In the notebook the original stays in `active` and the extended document is named `active_v2`.